The first submission of a wedding-speech writer came back rejected. Its developer has since polished the logo and homepage, and he keeps looking for a way to resubmit, or for some edit that will put the app back in the queue.

Neither exists. The product is a Linked billing app (Claude Platform OAuth, beta), which bills Claude API requests to customers' linked organizations. When its status in the Claude Console is **Not approved**, he can't publish it again himself, and saving a change doesn't begin a fresh review. Another review is requested through [Anthropic support](https://support.claude.com/en/articles/9015913-how-to-get-support).

The same holds when the rejected item is a change to an app that was already live. That change isn't rolled back: it remains in effect, and only people on the app's **Test users** list can make new connections. Organizations with invoiced billing don't meet this case, since Anthropic doesn't review their apps.